# Troubleshooting: Claude for Outlook stopped in the middle of a request

**Symptom.** You asked the Claude for Outlook add-in to do something, such as triage unread mail, and the Claude pane closed, reloaded, or quit working before the job was complete.

**Most basic cause.** The pane was not pinned. Outlook can close or reload an unpinned pane when you select another email, which stops Claude. Next time, select the pin icon at the top of the pane first, and only then send the request.

**Other causes.** Pinning does not prevent every interruption. These actions can still stop Claude:

- You pinned the pane while Claude was already working.
- You opened a draft: a reply, a forward, or a new email.
- You switched to another folder.
- Your organization blocks sensitivity labels, and you selected an email whose label is blocked or cannot be checked.

**Recovery.**

1. Open the pane again. If you are in a draft and Claude is not beside it, select the Claude button there and pin the pane once more.
2. Look at the chat. Your most recent conversation usually returns when the pane reopens, though the final part of it may be gone.
3. Inspect your mailbox for what Claude finished before the stop, for example emails it moved or flagged.
4. Send the request again.

Waiting does not help, because Claude does not pick the task back up by itself after it stops. Step 3 comes before step 4 because some of the work may already have been carried out, and a chat with a missing ending may not show it.